`maxTokens` and `max_tokens` are two spellings of one thing: the max-tokens setting of a Claude Messages API request, which the quickstarts set to 1000. The camelCase form belongs to the Anthropic Java SDK, as a builder method, and to the PHP SDK, as a named argument. The snake_case form belongs to the Ruby SDK, as a keyword, and to the Rust SDK, as a builder method.

```text
Java:  .maxTokens(1000)
PHP:   maxTokens: 1000
Ruby:  max_tokens: 1000
Rust:  .max_tokens(1000)
```